Priya is a graduate student who has been asked to prototype a small app that reads health records from a sandbox server. She knows how to call a web API but doesn't know how apps get permission to reach clinical data. The fhir-developer skill in Anthropic's Claude for Healthcare plugin, in the GitHub repository anthropics/healthcare, includes a reference file named smart-auth.md on this subject. It describes SMART on FHIR as the standard authorization framework for FHIR APIs, built on OAuth 2.0.

She installs the plugin with two commands:

```
/plugin marketplace add anthropics/healthcare
/plugin install healthcare@healthcare
```

Her sandbox is the right setting for it. The plugin is experimental, is provided as-is for evaluation against test/sandbox systems, and is not validated for clinical use.